**Can I point the OAuth validation call in Claude Managed Agents at a vault and have it check everything inside?**

The call targets one credential at a time. McpOauthValidate, in the Managed Agents API (beta), validates a single MCP OAuth credential, and its path identifies that credential by two IDs: the vault that stores it and the credential itself.

```
POST /v1/vaults/{vault_id}/credentials/{credential_id}/mcp_oauth_validate
```

To cover a vault with several OAuth credentials, list its contents with `GET /v1/vaults/{vault_id}/credentials`, then send the validation request once for each MCP OAuth credential. A vault may also hold static bearer tokens and `environment_variable` credentials, but this operation is defined for the MCP OAuth kind. Direct HTTP callers include `anthropic-beta: managed-agents-2026-04-01`.